**Why a plugin's write gets `{ deny }` in a cloud session**

Proxy and certificate variables, and any variable the settings `env` filters would not let a person's own settings file set, are denied to every plugin, built in or not, in a Claude Code session that asks its organization for its settings. Names set by the project, local, `--settings` or organization tier are also denied. Being enabled by the container's managed settings gives no exemption, because the session may be able to write that file. The `sec-default` README says this applies whether or not that mod is seated, and identifies the session as a Cowork cloud session.